**Is there a setting that controls where Claude Code gets its trusted root certificates from?**

Yes, the environment variable `CLAUDE_CODE_CERT_STORE`. Its value is a comma-separated list of sources, and Claude Code recognizes two: `bundled`, meaning the Mozilla CA (Certificate Authority) set that ships with Claude Code, and `system`, meaning your operating system's trust store. When you set nothing, the value is `bundled,system`, so both are trusted.

Export it in your shell before launching Claude Code, because shell variables are read once at startup. For terminal sessions you can also put it in the `env` block of `~/.claude/settings.json`:

```json
{
  "env": {
    "CLAUDE_CODE_CERT_STORE": "bundled,system"
  }
}
```